A supplier who has not answered a request for quote gets a drafted follow-up, called a chase draft, rather than being closed out on silence, and replies are tracked against the due date. Earlier in the loop, candidates are pulled from the plant's approved supplier list, with loud flags on any that are unapproved or single-source. Claude receives these instructions from `supplier-quote-request`, a skill in the Claude for Manufacturing plugin.